### How full is the session's context, and against which window?

When an auto-compaction window applies, a TypeScript Agent SDK session's usage is measured against that lower window; otherwise the reference is the model's context window. The `getContextUsage()` response reports whichever window is in effect as `maxTokens` and repeats the identical number in `rawMaxTokens`. Current usage appears as a token count in `totalTokens` and as a rounded share of the window in `percentage`.

```typescript
// q is the Query object that query() returned
const { percentage, maxTokens, rawMaxTokens } = await q.getContextUsage();
console.log(percentage, maxTokens === rawMaxTokens); // the comparison is true
```